**Q: Our staff use the Claude Office add-in with a shared Microsoft Foundry key, and we're retiring it in favor of keyless sign-in. What's the sequence?**

For Claude for Microsoft 365 on Foundry direct, users who connected with the API key keep using the stored key until they log out. Move them to keyless sign-in, which uses each person's Microsoft Entra ID token, in this order:

1. Deploy the updated manifest and wait until it reaches those users.
2. Ask them to log out and sign in again. Tell them first that logging out deletes saved Claude for Outlook conversations and writing style.
3. Regenerate the key in Azure Portal, under Keys and Endpoint, so that a stored copy no longer works.